**Does the Claude Tag Slack channels data source give me an identifier for a parent channel as the origin of a setting?**

It does, through the `slack_parent_channel` member. In the Anthropic Terraform provider, which is in public beta, the `anthropic_beta_claude_tag_slack_channels` data source uses `items.sources` to show the settings level each value comes from. Under both `items.sources.environment_id` and `items.sources.guest_policy`, `slack_parent_channel` has one read-only string, `slack_channel_id`. That string is the parent channel's identifier, and it starts with `slch_`. The attribute is named `slack_channel_id` even though it refers to the parent, so the full path for the environment setting is `items.sources.environment_id.slack_parent_channel.slack_channel_id`.